**I made a custom output style and now Claude Code doesn't seem to run tests before saying it's done. What happened?**

A custom output style replaces Claude Code's default one, and by default that removes the software-engineering instructions that came with it. The dropped guidance covers how to scope changes, when to add or omit code comments, what to do about security concerns, and verification habits such as running tests before declaring work complete. Without those, Claude Code behaves more like a general assistant than a software engineering assistant. To avoid the replacement, set this in the style's frontmatter:

```yaml
keep-coding-instructions: true
```